A compliance officer at a lender is about to add a state regulator to her watchlist and a newly adopted internal policy to her indexed library. She wants to know what each addition will actually change.

The customize skill in the regulatory-legal plugin of Anthropic's claude-for-legal repository spells out both effects. When a regulator is added, `/reg-feed-watcher` will sweep it on its next run, and `/policy-diff`, which matches new rules against the policy library, will accept inputs from that regulator's rulemaking feed. When a policy is added to the library, `/policy-diff` will include it when matching new rules, and the comment tracker will tag comments affecting that policy.

She makes each addition through `/regulatory-legal:customize`, which has Claude explain these downstream effects before she confirms.